A desktop developer at a tutoring company maintains a C# app and wants live video in it, but the Zoom Video SDK for Windows is native C++. She needs to know how the two sides get connected. The UI Integration Guide for Zoom Video SDK Windows, part of the partner-built Zoom plugin in the GitHub repository anthropics/knowledge-work-plugins, answers this with C++/CLI wrapper patterns. WinForms and WPF apps both require such a wrapper, while Win32 apps use the SDK directly.

Four of the guide's patterns cover the traffic across the boundary. Pattern 3 uses `gcroot<T^>` for native-to-managed callbacks. Pattern 4 pairs a destructor with a finalizer to implement IDisposable and guarantee native cleanup. Pattern 5 handles string conversion between `String^` and native strings, and Pattern 6 handles array and buffer conversion for binary data. The guide presents them as general patterns that apply to any native C++ library.